The `EnvironmentWorker` class serves as the worker for self-hosted environments in Managed Agents (beta). Its name is the same in all three SDK languages, but its location differs. Python provides it in `anthropic.lib.environments`, TypeScript in `@anthropic-ai/sdk/helpers/beta/environments`, and Go in `anthropic-sdk-go/v2/lib/environments`. The factory `client.beta.environments.work.worker(...)` returns this class as well.

```python
from anthropic.lib.environments import EnvironmentWorker
```